**Worked example: Blast Radius and a deletion in another folder**

Blast Radius, found at `claude-code/mods/blast-radius` in the anthropics/claude-code-playground GitHub repository, is a small, complete example of a Claude Code mod that pauses a tool call and asks the user to decide. It shows what a risky shell command would change before the command runs. Suppose Claude calls Bash with this line:

```bash
cd dir && rm -rf *
```

**Finding the folder.** The line moves first, so Blast Radius measures inside `dir`. It does the same for `pushd`/`popd` and `git -C dir`. A `cd` wrapped in `( ... )` would count only inside the parentheses, as in the shell. Earlier the mod ignored a leading `cd` and measured the wrong folder; an independent review before release caught this, and it was fixed.

**Listing the files.** For `rm -r`, `rm -f` and `rm -rf`, the mod expands globs and `~`, then reports the files with their count and total size. Sizes come from `du -k`, which works on both macOS and Linux. (Had the command been `git clean`, the untracked paths would come from `git clean -n` with the same flags.)

**An awkward filename.** If the glob matches a file called `-delete`, `find` could read the name as an action while measuring. The same review found this, and relative paths are now given to `find` with a `./` prefix.

**Answering.** The pane opens with Cancel focused, so an immediate Enter refuses the deletion. Should an error occur during the hold, the command is also refused. A second held command waits in a queue, and the buttons answer only the command on display.